**Asking Claude 3-era models to show their reasoning**

To see how a Claude 3-era model reasons toward a reply, the prompt can request the reasoning explicitly and name a tag to hold it:

```
Before answering, explain your reasoning step-by-step in <thinking> tags
```

The technique pairs chain of thought prompting (step-by-step reasoning) with XML tags like `<thinking>` and `<answer>`. A reference answer in the evaluation set of the Claude Cookbook "Retrieval augmented generation" guide, dated July 2024, describes the combination.